Rafael followed the usual fix for a Go module that wouldn't download in his Claude Code cloud session, in an Anthropic-hosted environment with **Limited** network access. He added `go.example.com`, a host he trusts, to **Allowed domains** and put this line in the setup script:

```bash
go env -w GOPRIVATE=go.example.com
```

(Trust matters because Go skips `sum.golang.org` verification for hosts in `GOPRIVATE`.) He then retried in the session he already had open, and the download failed again.

Two steps are left to check. First, the module's code may be on a different host from the one in its import path. If so, that second host also goes in the **Allowed domains** field. Second, the edited setup script hasn't run yet: Rafael needs to start a new session, which runs the updated script, and retry the download there.